**`settings` and the first apply on an existing Claude Tag channel or workspace**

`settings` is the argument of `anthropic_beta_claude_tag_slack_channel` and `anthropic_beta_claude_tag_slack_workspace` that holds what Claude Tag stores. If the Slack channel or workspace is already set up, the first `terraform apply` wipes each stored setting that `settings` lacks. Nothing restores them, and Claude may end up on or off as a result. Write out every setting worth keeping, or import the channel or workspace. These resources use the beta Claude Tag API, for Claude Enterprise organizations only.